**Q: I script Claude Code plugin installs for new laptops. After an install finishes, is there a machine-readable way to know that the plugin still needs configuring?**

Read `unsetOptionCount` from the JSON result. Claude Code 2.1.323 (November 12, 2026) added that field to the result of `claude plugin install --json`. It reports how many of the plugin's `userConfig` options, the plugin's user-configurable settings, are not yet set. Have your script run the install with the `--json` flag and look at the number: anything above zero means that some `userConfig` options still have no value. The field is a count of unset options. It arrived in 2.1.323, so confirm with `claude --version` that the laptops have that version or later before the script depends on it.